**Q: Isn't the "talk to an attorney" message for non-lawyers in the corporate-legal plugin just a boilerplate disclaimer?**

The plugin's cold-start-interview skill presents it differently, and has Claude say outright, "This isn't a disclaimer." Anthropic's skill describes the non-lawyer handling as the plugin knowing the difference between two things. One is what it is good at: research, organization and structure. The other is licensed legal judgment about your specific situation, which the skill says a tool can't give you. It adds a practical point about cost: "A few hours of a lawyer's time at the right moment is usually cheaper than the mistake."